An IT administrator gets a ticket: an engineer put `"disableClaudeAiConnectors": true` in his own Claude Code settings, yet his claude.ai connectors still show up in the Claude desktop app. Connectors are MCP servers added through claude.ai, and in the desktop app's local and SSH sessions the app delivers them in-process, rather than Claude Code fetching them.

In those sessions, `disableClaudeAiConnectors` applies only from the managed settings that reach the session, so the engineer's own copy is not what counts. The administrator places it in managed settings and confirms the machine runs Claude Desktop v6.6395.0 or later, which the setting requires there:

```json
{
  "disableClaudeAiConnectors": true
}
```

One exception remains afterwards. Some connectors that Anthropic adds with no sign-in, such as Claude Docs, stay on in local and SSH desktop sessions.